**Q: A coworker told me any serious app that asks Claude about documents has to use RAG. Am I doing it wrong by putting the whole file in the prompt?**

Your coworker is overstating it. Retrieval Augmented Generation (RAG) splits documents into chunks and gives Claude only the relevant ones, but it is not always necessary. Sometimes putting everything into one prompt works fine. The decision comes down to whether the technical overhead of implementing chunking, search and retrieval makes sense for your particular application. In other cases RAG becomes essential for making a system practical and performant, for instance when the documents no longer fit in a single prompt.